Two versions of a newsletter subject line went out to a bicycle retailer's customers last month, and the marketing team still argues over which one won. Tomás, the team's analyst, notices that nobody wrote down what they expected or what result would settle the matter. He wants the next experiment in Klaviyo set up properly.

The `klaviyo-ab-testing` skill in the Klaviyo Skills – Automations.app plugin is meant for this work. Its marketplace listing says it designs and interprets Klaviyo campaign, flow, or form tests "with a clear hypothesis and decision rule." A hypothesis states the expected outcome, and a decision rule states which result leads to which choice. Tomás's last test lacked both. Because the skill covers interpretation as well as design, it applies before a test and after it.

He adds the plugin by selecting "Add to Claude" on its page in the Claude plugin marketplace.